Sometimes a coding agent truly cannot go on without a helper's answer. At a company that makes CAD plugins, Claude Fable 5.1 is the lead agent and starts subagents, helper agents for delegated pieces, through a tool that returns at once. When the lead needs a subagent's geometry fix before its next step, it has no action that means "hold until that is done." The developer considers making the start tool block again.

A second tool solves it instead. Keep the start tool returning immediately, keep passing each finished result back in a later `user` message, and give the lead a separate tool it can call to wait for a result. Waiting then becomes the lead's choice. Claude Fable 5.1 still often waits, and on coding tasks the lower average completion time comes from runs where it does other work.